`gateway.image` and `tunnel.client.image` point the Helm deployment of a Claude Enterprise MCP tunnel at images that you built for a forward proxy. The first key is for `tunnel-gateway` and the second is for `tunnel-client`, and each takes a `repository` and a `digest`. A pull Secret is listed under `imagePullSecrets` and must be created before deployment. Check for your digests when you render the chart.

```yaml
gateway:
  image:
    repository: <your-gateway-repository>
    digest: <your-gateway-digest>
tunnel:
  client:
    image:
      repository: <your-client-repository>
      digest: <your-client-digest>
```